Priya, an IT consultant, is helping a client who wants to build websites through Claude. Before recommending anything, she likes to write down every action that an add-on makes available.

The add-on is WeInc, a connector in the Claude marketplace that makes and publishes real websites from a chat. It provides 18 tools:

- `add_item`
- `browse_styles`
- `check_domain`
- `contact_button`
- `create_website`
- `edit_website`
- `import_page`
- `add_booking`
- `connect_domain`
- `my_websites`
- `publish_website`
- `read_website`
- `request_change`
- `search_check`
- `site_qr`
- `start_website`
- `website_details`
- `website_enquiries`

Her client works in ordinary language, with requests such as "put this page online" or "any new enquiries?". Priya also notes that a WeInc account is needed, that nothing is bought in the chat, and that Claude asks before anything goes live.